`_meta.ui.csp` is where an MCP App (an interactive UI shown inside Claude's conversation) declares the external origins that a `ui://` resource needs. The letters stand for content security policy, which blocks every external origin by default. The declaration is made for each `ui://` resource. It belongs on the content item that the `resources/read` handler returns, next to the rest of that resource's `_meta.ui` settings.